Katana Cloud Inventory's integration with Claude is described as "permission-aware" in its Claude marketplace listing. In the listing's words, "each user only sees and changes what their Katana permissions allow." The listing states a second limit as well: records can't be deleted. Katana Cloud Inventory is inventory management software for product businesses.